Comparing what a session has spent so far with its spending cap takes two pieces of data, and Claude Managed Agents (beta) delivers them together in one event. The first is the `usage` object, with totals accumulated over the whole session, identical to what fetching the session object returns. The second is `budget`, present only for sessions that have one. C# and Go code reads them as `Usage` and `Budget`. The event carrying this snapshot is `session.usage`.